# Choosing how a Claude Code self-hosted runner authenticates outbound traffic

A self-hosted runner is the process that executes Claude Code cloud sessions on your own Linux or macOS hosts. Self-hosted environments are in public beta on Team and Enterprise plans. Three flags decide which credentials the runner uses to reach the outside.

**Your egress proxy needs a credential that a command can print.** Use `--proxy-authorization-command <command>` (`SELF_HOSTED_RUNNER_PROXY_AUTHORIZATION_COMMAND`). The runner executes that shell command for every connection to the proxy, trims its stdout, and sends the result as the `Proxy-Authorization` header value.

**Another process rotates the proxy token in place.** Use `--proxy-authorization-file <path>` (`SELF_HOSTED_RUNNER_PROXY_AUTHORIZATION_FILE`). The file is read again for each proxy connection, and its trimmed contents become the header value.

Both proxy flags are unset by default and share the same conditions:

- `HTTPS_PROXY` or `HTTP_PROXY` must be set.
- Claude Code must be v2.1.238 or later.
- Only one of the two can be used; they can't be combined. Neither can be combined with `--agent-proxy-url`.

**You don't want to manage git credentials for github.com.** Use `--use-anthropic-git-proxy` (`CLAUDE_RUNNER_USE_GIT_PROXY=1`), which is off by default. Repositories on github.com are then cloned via the Anthropic git proxy instead of customer-managed git auth. The runner refuses to start unless it has `--capacity 1` and git 2.32 or later, and the flag also needs Claude Code v2.1.267 or later. It supersedes the URL rewrite flags, `--git-host-rewrite` and `--git-ssh-rewrite`.

| Need | Flag | Minimum Claude Code version |
| :- | :- | :- |
| Header value from a command | `--proxy-authorization-command` | v2.1.238 |
| Header value from a rotated file | `--proxy-authorization-file` | v2.1.238 |
| github.com clones without your own git auth | `--use-anthropic-git-proxy` | v2.1.267 |